Hoping to preview how a joke mascot would look, a teammate on a chess-coaching product uploads it while the app is waiting on Anthropic's decision. He expects an "are you sure?" prompt. None appears.

A Linked billing app in the Claude Platform OAuth beta saves edits without confirmation whenever its status is **Testing**, **In review**, or **Not approved**, and that covers a live app whose change is in review. A name, homepage, or redirect URI edit is stored on **Save changes**, while a logo is stored the instant it's uploaded or removed on the **Appearance** tab. The status stays the same in each case.

During a review there's a further effect: the edited app replaces what Anthropic is reviewing. The mascot is now part of the submission, so the team should upload the intended logo in the Claude Console to replace it.